Does a model that accepts token-spend tuning in Managed Agents also accept it in the Messages API on the same cloud? On Claude Models on Google Cloud (Anthropic managed) and Claude Platform on AWS, yes, since both APIs list identical models. On Amazon Bedrock the answer has to be checked per model, because Managed Agents lists 17 and the Messages API lists 11. No other cloud platform has this mismatch in its lists for the effort parameter.